**When AWS operates the service and tools run in your account**

There is one way of using Claude Managed Agents (beta) in which the service is run by AWS, the built-in tools of the agent run inside your AWS account or on a machine of your own, and the setup instructions come from AWS's documentation. That route is Amazon Bedrock. It is distinct from Claude Platform on AWS, where Anthropic operates the service.